**Which OpenAI endpoint reaches Claude**

A developer sending a conversation to Claude through an official OpenAI SDK should target `POST /v1/chat/completions`, the Chat Completions endpoint, which Python code calls with `client.chat.completions.create`. Pointing the client at the Claude API does not make every OpenAI interface available. In particular, Anthropic's OpenAI SDK compatibility layer has no support for `POST /v1/responses`, the Responses API, so requests need to be written in Chat Completions form.